Writing her organization's private review instructions for plugin submissions, Elena added a request for an extra finding of her own. She then asked where that finding would appear in the results, expecting a new field.

No new field appears. In the scan-plugins action from anthropics/claude-plugins-community, the shape of the review's output is defined in `policy/schema.json`, and the answer consists of that schema's five required fields only. Whatever a private prompt, passed through the `policy-prompt` input, asks for beyond those fields goes into `violations`. Elena should therefore look for her extra finding inside `violations` when she reads the verdict, and can open `policy/schema.json` to see the full output shape before she writes more instructions.